**Head office has to see Claude usage across all the organizations under it. Which credential gives that view, and what do the rows mean?**

Create a key with the `read:analytics` scope at the parent organization level. With it, both endpoints of the beta Usage and Cost Analytics API, `GET /v1/organizations/analytics/usage` for token and request counts and `GET /v1/organizations/analytics/cost` for spend, report across the child organizations, meaning the organizations linked under the parent. Unless you ask for a split, every row is a combined figure that adds the children together.

That combined figure has a silent gap. Any child organization with HIPAA readiness enabled is omitted from it, and the response carries no flag or message telling you so.